**Writing an error handler for `was found without a corresponding ... block`. What should it check, and in what order?**

In the Claude API, a `server_tool_use` or `mcp_tool_use` block with no result block marks a server tool that is still waiting to run. This error means your follow-up request keeps it from running. Inspect the error text and the previous `stop_reason`, and take the first case that matches:

1. The message ends with ``but no `<name>` tool was provided`` or `is not available after the last message`. The request no longer defines the tool, so resend the same `tools` array, plus the same `mcp_servers` for an MCP tool.
2. `stop_reason` was `tool_use`. Send only `tool_result` blocks, one per client `tool_use` block.
3. `stop_reason` was `pause_turn`. Remove the user message you added.